**Q: Claude Data only does dashboards, right? I need something more narrative for a quarterly update.**

Dashboards are just one of the formats. Claude Data can make three others from the same connected data:

- **Scrollyteller:** a scrolling story built from your numbers.
- **Visual short:** a short video that walks through your numbers.
- **Visual analysis:** a written summary of your numbers.

For a quarterly update, choose Scrollyteller if readers should scroll through a story, Visual short if they'd rather watch, or Visual analysis if they want prose. You can ask in a chat, for example: "Turn this quarter's revenue numbers into a data story." Claude Data is available on Pro, Max, Ultra, Team, and Enterprise plans.